`meeting:read:admin`, `recording:read:admin` and `user:read:admin` are the scopes listed as required for a Zoom AI Companion integration in the guide of the partner-built Zoom plugin (anthropics/knowledge-work-plugins). Each covers a different kind of data. `meeting:read:admin` reads meeting data, including summaries. `recording:read:admin` gives access to recordings and transcripts. `user:read:admin` reads user data for archives.